**Q: Claude Agent SDK: which tools for an agent that reads and changes code but has no shell?**

Use `Read`, `Edit` and `Glob`. That set lets an agent analyze and modify code, and it leaves out `Bash`, the tool that runs terminal commands. It sits between the read-only set (`Read`, `Glob`, `Grep`) and the full-automation set (`Read`, `Edit`, `Bash`, `Glob`, `Grep`).

Where you put the three names matters. Pass them as the `tools` option to limit the agent's built-in tools to that set. If you list them in `allowedTools` (TypeScript) or `allowed_tools` (Python) instead, you only pre-approve them, and the agent can still call other tools, including `Bash`, subject to your permission mode.